**Conversation content in Claude Desktop on Claude for Government**

Conversation content in Claude Desktop on Claude for Government stays on the user's device. The exception is **Telemetry content capture** on the Config page: any content categories selected there are also sent to the agency's own OpenTelemetry collector. Model requests are proxied through the Claude for Government service to the model endpoint inside the FedRAMP High boundary, and the service keeps per-request metadata only, with no content.